**"We already subscribe to Claude, so can we pay through our account?"**

If a subscription is all that the customer's organization has, and it lacks its own Claude API access, the answer is no: it's unable to link your OAuth app at all. The customers you can charge are those whose organization settles its API usage with Anthropic directly, either by being invoiced or by using prepaid credits. This is the eligibility rule of Linked billing, the beta part of Claude Platform OAuth that bills an app's requests to a customer's Claude organization.